After moving to a newer release of the video library, a developer on an online music school's app worries that names used throughout her code, and the way she sorts out errors, may no longer line up with the library.

Two steps of the Version Drift upgrade checklist for the Flutter Zoom Video SDK cover this. The checklist is part of the partner-built Zoom plugin for Claude in anthropics/knowledge-work-plugins.

Step two says to re-validate API enum names and helper method signatures. She confirms that the named values and the helper calls in her code still match the upgraded Flutter wrapper.

Step four says to re-check event constants and error handling mappings. She confirms that the events her app listens for, and the handling it assigns to each error, still match too.

The plugin's page opens with the warning behind both steps: the wrapper, the native SDKs and the docs can drift independently.